**Handing off the machinery behind a translation-checking agent**

A freelance subtitle editor has a small script that asks Claude to check translated captions, calls a glossary lookup, and repeats. The script lives on a rented server that she keeps forgetting to patch, and she would rather not run any of it.

Claude Managed Agents suits her. On this build path, Anthropic hosts three things for the developer. The first is the agent loop, the cycle that her script currently handles by repeating itself. The second is tool execution, the running of the tools that the agent uses. The third is the runtime, the environment in which the agent runs. Neither of the other two paths offloads as much to Anthropic: the Claude Agent SDK runs in a process she would operate, and the Messages API would leave the loop, tools and infrastructure to her.